The **GitHub Actions** tile in the Claude Console opens a wizard that sets up Workload Identity Federation (WIF), through which workflows exchange GitHub identity tokens for short-lived Anthropic access tokens. To reach it, open the Workload identity page at `platform.claude.com/keys/workload-identity` and click **Connect workload**. The wizard then walks through registering the federation issuer, creating a service account and creating a federation rule. Whoever runs it must have permission to create all three kinds of resource in the Anthropic organization.